The team behind a language-tutoring service is building an admin screen with one row per school and a column showing who holds that school's retained conversations. The service calls Claude through Amazon Bedrock. Some schools have a storage bucket to display, while others have none, and the developer doesn't know what to write in those rows.

The schools with buckets use Enterprise Frontier Safeguards (EFS), which keeps retained prompts and responses in storage that the customer controls. For an end customer of a Bedrock platform who doesn't use EFS, Amazon both stores and reviews the requests, if those requests are retained.

The column for a non-EFS school can therefore read "Amazon, if retained." The same applies to a school that later leaves EFS or loses approval: without EFS, Amazon stores and reviews its retained requests.